**`Startworkitemengagement` and `listEngagements` (Zoom Contact Center API)**

`Startworkitemengagement` starts an engagement and is a POST to the singular path `/contact_center/engagement`. `listEngagements` lists engagements and is a GET on the plural path `/contact_center/engagements`. The two paths differ only by the final "s". Both operations appear under the Engagements tag in the reference of the partner-built Zoom plugin, in the repository anthropics/knowledge-work-plugins.

```
POST /contact_center/engagement    Startworkitemengagement
GET  /contact_center/engagements   listEngagements
```